Ravi automates staff offboarding at a logistics company. Two workers in his job queue pick up the same departing employee and both try to remove the Zoom user at once. One receives this error:

```json
{
  "code": 429,
  "message": "Too many concurrent requests. A request to disassociate this user has already been made."
}
```

This 429 is about concurrency rather than request volume. According to the rate limiting guide in the Zoom plugin from Anthropic's knowledge-work-plugins repository, Zoom enforces single-concurrency limits, called lock-key limits, on certain resource operations. Only 1 concurrent DELETE is allowed on the same userId. A POST to `/v2/users` blocks GET, PATCH, PUT and DELETE until it completes.

Ravi should make sure that one DELETE at a time runs for a given userId, and let a POST to `/v2/users` finish before sending those other calls.